**Worked example: researching a Cosmos network with BlockchainQuery**

A user who follows Osmosis, a network in the Cosmos family, wants live information on staking and governance. The user adds BlockchainQuery from the Claude marketplace. According to its listing, the plugin connects Claude to 60+ blockchain networks in real time by way of Pocket Network's decentralized RPC (remote procedure call) gateway.

First, the user checks the request against what the plugin covers. BlockchainQuery supports queries on staking positions and governance proposals, alongside balances, transactions, blocks, smart contracts, token metadata and domain resolution. Both topics are in scope.

Next comes orientation. Two of the plugin's listed tools, `list_chains` and `get_chain_info`, belong to no single protocol, and their names point to the chains themselves.

The six listed Cosmos tools can then be matched to the user's questions by name:

- A question about a staking position matches `cosmos_get_staking`.
- One about validators matches `cosmos_get_validators`.
- Governance proposals line up with `cosmos_get_governance`.
- A balance check corresponds to `cosmos_get_balance`.
- A follow-up on a specific transaction fits `cosmos_get_transaction`.
- A question about a block fits `cosmos_get_block`.

This matching rests on tool names, since the marketplace listing presents the tools without parameters.